Farah maintains a document-review service whose agents resend a growing pile of tool results on every turn. She wants to add a timestamp per turn but worries that it will defeat caching.

The agent loop in the Claude Cookbook notebook "Multi-agent teams under latency pressure and budgets" shows the Messages API call in Python:

```python
resp = await client.messages.create(
    model=MODEL,
    max_tokens=16000,
    system=system,
    tools=tools,
    messages=messages,
    cache_control={"type": "ephemeral"},
    output_config={"effort": EFFORT},
    **({"metadata": {"user_id": USER_ID}} if USER_ID else {}),
)
```

The top-level `cache_control` turns on automatic prompt caching. Because the elapsed-time line goes at the tail of the newest user message, everything before it is normally still a cache hit on the next call. The `output_config` field passes the effort setting, and `metadata` with `user_id` is included only when `USER_ID` is set. The notebook's default model is `claude-fable-5-1`.